Best coverage of the Model Context Protocol spec and earliest access to new features are the two qualities that decide the default framework in Anthropic's `build-mcp-server` skill. The skill acknowledges that other frameworks exist but limits Claude's recommendations to two, chosen for spec coverage and Claude compatibility. Of those, the one marked as the default choice is the official TypeScript SDK, whose package name is `@modelcontextprotocol/sdk`.